After a server-side fallback on the Claude API, where do the tokens of the earlier attempts show up? They are absent from `usage.output_tokens` and from `thinking_tokens`, the response's count of reasoning tokens, and the same is true of compaction summaries and advisor calls. All three kinds appear as entries in `usage.iterations`. A per-entry reasoning figure isn't available there, since those entries carry no thinking count.